Anthropic's "Building Effective AI Agents" guide sorts problems into three levels of complexity and assigns an architecture to each. Single-domain problems, such as answering product questions, processing returns or generating reports, go to single agents. Multi-domain but predictable problems, such as employee onboarding, compliance workflows or standard analysis tasks, go to sequential or parallel workflows. Complex, open-ended problems, such as strategic analysis, research projects or system troubleshooting, go to multi-agent architectures.